**Q: How does the math-proof siege skill tell whether I passed it a file or typed the problem itself?**

The /math-proof:siege skill for Claude Code first removes any leading NAME=value settings. If what remains is a single line that, taken whole, is the path of an existing file, that file is the problem file. For this test, surrounding whitespace and one pair of enclosing quotation marks are removed, and backslash-escaped spaces are read as spaces, so paths with spaces work. The skill tells Claude to check existence with Read or Glob, not the shell. When the text is neither an existing file nor something that can only be a file path, everything remaining to the end of the message is the problem statement, taken verbatim with its line breaks.